Three Claude API workloads share a prompt prefix across their calls: one fires every 40 seconds, one every half hour, one every two hours. Measured from request start to request start, those gaps point to three different answers. The 40-second workload belongs on the 5-minute TTL (time-to-live, how long a prompt cache entry lasts). The half-hourly one fits the 1-hour TTL, unless it runs on Claude Fable 5.2, Claude Fable 5.1 or their Mythos counterparts, where keep-alive refresh requests on the 5-minute TTL are usually cheaper. The two-hour workload gets no direct help from either TTL.